Each **Test users** list in Linked billing (Claude Platform OAuth, beta) belongs to exactly one app and names the people who can link organizations to that app before it is live. A list holds up to 10 people. Because lists aren't shared, someone named on one app's list gains no ability to link to a second pre-launch app.